Handing ownership of a Claude Team or Enterprise organization to a colleague is confirmed by typing that colleague's email address into a modal. The modal appears after the person who currently holds ownership opens the Role dropdown beside the colleague and picks "Primary Owner." Since each organization can have only one Primary Owner, completing the confirmation passes the role to the new user.